Every personal permission is in place for the engineer bringing a company-held key to a subtitle-editing tool on Claude Platform on AWS. Her manager asks whether anything outside her own access could still stop the job.

Three things could, and all of them concern the organization and not her account. Before setting up a customer-managed encryption key (CMEK), she confirms that:

- CMEK is turned on for the organization.
- The Compliance API is on.
- Anthropic has approved the organization for Access Transparency.

The last two matter at the moment of attaching. Without the Compliance API and the Access Transparency approval, Anthropic can refuse to attach the key to the workspace. Because that approval is Anthropic's to give, she checks on it before creating the AWS KMS key and writing its policy.